Mei expects her client to ask about interest rates and would like some outside reading in her notes. She also wonders whether looking it up reveals who the client is.

The `/pre-meeting` skill in Anthropic's Claude for Financial Advisors plugin admits outside content to the prep document only from a connected, vetted provider, for example Capital Group. Nothing comes from a web search Claude chose to run or from memory. The skill's reasoning is that unvetted content that sways a client's decision is a liability a vetted provider's is not.

No client data goes to the research platform, because a query is the topic alone. What comes back has limits too. A research finding never fills a missing household, portfolio, plan or meeting fact, and it never becomes a recommendation.